**We use `inference.provider: bedrock` on self-hosted Claude Managed Agents today. Can I just add a gateway URL to put our own model gateway in the middle?**

A URL alone won't do it, because the model gateway settings are used only when `inference.provider` is `gateway`. Switch the provider, then supply four required settings that come without defaults: the address, the request format, the model ID map, and the source of the gateway credential.

```yaml
inference:
  provider: gateway
  gateway:
    url: "https://gateway.example.com/model/{model}/invoke"
    format: bedrock-invoke
    model_map:
      "<model ID agents name>": "<model ID the gateway expects>"
  credentials:
    supplier: env
    env:
      var: GATEWAY_KEY
```

In dotted form, those are `inference.gateway.url`, `inference.gateway.format`, `inference.gateway.model_map`, and `inference.credentials.supplier`. The `env.var` line appears because the `env` supplier needs it. Restart the servers after the edit and confirm that they started.